**How to run a company-wide skills library the way Brainlabs did**

Skills are custom additions that extend Claude's capabilities. The media agency Brainlabs built a library of them on top of Claude Cowork, and these steps follow its approach as Anthropic's case study reports it.

1. **Put the library where staff already work.** Brainlabs chose Notion, which already held its knowledge base, meeting notes and team workflows, so non-developers could author and use skills directly.
2. **Keep one authoritative copy.** Notion packages each skill and pushes it to GitHub for revision, but the Notion page remains the source of truth.
3. **Open reading and proposing to everyone.** Any Brainlabs employee can read the details of any skill, and a "suggest a skill" process takes proposals for new automations without routing them through engineering.
4. **Write down the standard.** An org-wide skills guideline set the quality bar.
5. **Assign owners and limit data access.** Each skill has a designated owner, who reviews and approves changes before they go live. A skill pulls only what the person running it is already authorized to access, which keeps data isolated by design.
6. **Audit for sprawl.** Brainlabs built a Claude-powered "skills auditor," itself a skill, which checks every other skill for duplication, overlapping instructions and token inefficiency, then proposes consolidations and rewrites. CTO Ben Vincent said it came after versions 2, 3 and 4 of the library got unwieldy from over-enthusiastic agent creation across the company.
7. **Measure real use.** The team uses the analytics API to see which skills are actually used inside chains of thought, so that evidence and not enthusiasm decides how the library grows.